Inverted items serve as a smoke test, a quick sign of trouble, in Claude Platform's eval health checklist. An item is inverted when a clearly weaker variant outscores a clearly stronger one on it. A real inversion is possible, but a bug in the case or in the grader is far more often responsible. That makes these items a good place for an auditor to look closely.